`confirm` is an approval callable that you can pass to the browser toolset, a beta class in Anthropic's Python and TypeScript SDKs that runs Claude's browser use tool. Once it is set, the SDK invokes it ahead of every call that is about to run. Its reach isn't limited to `javascript_exec` and `file_upload`, the two members (toolset actions) that require it: ordinary members such as `left_click`, `type` and `navigate` pass through it too. A toolset with no `confirm` callable asks nothing.